**Q: Our test rig has a much faster connection than production, and it starts the timer once the request has gone out. Is that fine for evaluating Claude API message threads?**

Both choices hide the effect you want to see. A message thread removes the repeated upload of the conversation: each call after the first sends only its new messages. A timer that starts after the request is sent leaves the upload out of the measurement. A faster link than production's understates how long that upload takes for real traffic.

Start the clock before the request is sent, and run the measurement over production's uplink. Otherwise the timing misses the very thing the thread removes.